**What counts as success when Claude summarizes legal documents**

The Claude Cookbook guide "Summarization with Claude", published August 7, 2024, works through a range of techniques for condensing documents with Claude. Its emphasis is on legal documents, which tend to be long, dense with fine print and full of specialist terminology. Its conclusions concern how a team should think about quality.

The first conclusion is that no single technique is enough. The guide describes building a perfect summarization system, together with the framework that evaluates it, as an art. Success comes from combining methods, such as prompt design, handling of long inputs and several kinds of evaluation.

The second concerns subjectivity. Readers value different things in a summary, and the best version depends on the use case, the audience and the level of detail wanted. The guide accepts that summarization is very subjective, yet holds that feasible ways to evaluate it exist and that a team can reach results it feels comfortable with.

The third sets the yardstick. A summary from Claude is not measured against 100% accuracy. The comparison is with how well you could carry out the same complex task yourself.

That comparison explains where the guide locates the benefit of a methodical approach. It points to Claude's speed and efficiency: when Claude does the condensing, people can spend their time on the real decision making.